**Q: When I run `ant apply .` in the claude-quickstarts self-hosted Docker demo, where do the agent's settings and system prompt come from? And does it create things straight away?**

Both come from one Markdown file, `agents/sandbox-demo.md`. Its frontmatter is the agent's configuration, and the prose in the file is the system prompt. The self-hosted environment, the queue that your host polls for managed-agent sessions, is declared separately in `environments/self-hosted.yaml`. Creation waits for you: `ant apply` first shows the plan, and it creates the agent and the environment once you approve. The IDs of the two new resources are then recorded in `claude-lock.json`.